**While creating an MCP tunnel in the Claude Console I also made a federation rule. Can that rule's token call Messages too?** *Hoping to reuse it.*

It can't. A Workload Identity Federation rule created from the Console's create-tunnel modal window has its `oauth_scope` locked to `workspace:manage_tunnels`. That scope opens the MCP tunnels API, which means the token can:

- create, list, get, and archive tunnels
- register and archive CA certificates
- reveal and rotate the tunnel token

Messages is not part of that scope, and a request to an endpoint outside a token's scope returns HTTP 403. For calling Claude, use a rule scoped to `workspace:inference` or `workspace:developer`.